**One organization blocked, or all of them**

In Claude for Government, usage on self-managed seat tiers stops in every organization sharing a funding pool when that pool, the billing account, runs out of balance. A different event touches just one organization and leaves the others on the account unaffected. That narrower event is an organization reaching its spend cap, the limit on what it can spend from the account in a 5-hour or 7-day window.